**A new workspace doesn't have to mean a new key**

An event-ticketing company adds a Claude Platform workspace whenever it starts a product: seat finder, refund helper, venue guide. Its provisioning script creates a fresh encryption key each time, and the key list keeps growing.

With customer-managed encryption keys (CMEK), where the customer's own key guards data stored at Anthropic, the unit of protection is the workspace. That holds on Claude Platform, Claude Platform on AWS, and Claude Models on Google Cloud (Anthropic managed). One key can serve several workspaces, so the script could reuse a single key for all three products.

Which data the key protects also depends on the product, so the team should check the coverage for the one it uses. Claude Enterprise works differently: there, one key protects the whole organization.